# Inheriting an MCP tunnel: identify it before you install

An engineer joins a Claude Enterprise organization, hears that "there's already a tunnel", and is asked to deploy the MCP tunnel stack on another Kubernetes cluster. The next step depends on what an Owner finds under **Organization settings > Tunnels** in claude.ai, at `https://claude.ai/admin-settings/tunnels`.

**Case A: the page marks a research preview tunnel.** Any one of three signs is enough: a **Beta** badge, a **Beta token**, or a missing **Connect tokens** section. Such a tunnel has its own procedure for upgrading from research preview. Read it before starting the standard setup.

**Case B: the page has Connect tokens and no beta markers.** For another install of this tunnel, nobody creates a second one. The Owner stays on the existing tunnel's page, clicks **Create connect token**, and names the token for the new install. A connect token is the credential that a tunnel client connects with, and any client using it can receive any request for the tunnel. The new install's `values.yaml` repeats the same ID, domain, and routes, and sets a `gateway.replicaCount` (2 by default) that keeps all installs together at three tunnel clients at most.

**Case C: no tunnel is listed after all.** The Owner clicks **Create tunnel** and enters a name. It deserves some thought, as there is no renaming afterwards.

In cases B and C, the engineer needs two values from the tunnel's page:

| Field | Shape |
| --- | --- |
| **Tunnel ID** | Starts with `tnl_` |
| **Domain** | Looks like `abc123.tunnel.anthropic.com` |

The Owner gives these to the engineer and sends any tokens through the organization's secrets manager.